**I assumed any token that my agent's scripts use has to be readable inside the sandbox. Is there really no alternative when I self-host Claude Managed Agents?**

There is one: the environment variable credential. With it, the agent's commands can call a service while the sandbox holds only a placeholder for the secret. The egress gateway, a proxy named `cma-egress` that sits between the sandboxes and the internet, swaps in the real value on requests to the hosts that the credential lists. For a GitHub token, the credential would list `api.github.com`, and the script would send the placeholder. The gateway is off by default and has to be on, or the server refuses these credentials. Each host that the credential lists must also appear in the server's `egress.allowed_hostnames` setting.